On a device where a Claude add-in for Excel, PowerPoint, Word, or Outlook is being opened for the first time, Claude might read a document or email that has a blocked Microsoft Purview label. That first opening is one example of an add-in being unable to load the organization's list of blocked labels, and until the list loads, Claude may read and work with such content. Devices without the list are a gap in sensitivity label blocking, which is available on Enterprise plans to members signed in with an account in their Claude organization.